**Q: What goes in `{eligibility_list_id}` when downloading an eligibility list? The list's name?**

It takes an ID, and specifically the ID of a version. In the Claude API's Download Eligibility List endpoint, `GET /v1/user_profiles/eligibility_lists/{eligibility_list_id}/content`, the `eligibility_list_id` path parameter is a string naming the version whose file you want. These IDs have the form `elst_...`.

When no version of an eligibility list that your organization can read has the ID you sent, the API answers with HTTP 404 and the error code `eligibility_list_not_found`. Calls need the beta value `platform-efs-attestation-2026-11-05` in the `anthropic-beta` header, and the endpoint is open only to platforms Anthropic has approved for it.